The `plugin.json` manifest that `/plugin-dev:create-plugin` has Claude write in Phase 4 follows this template:

```json
{
  "name": "plugin-name",
  "version": "0.1.0",
  "description": "[brief description]",
  "author": {
    "name": "[author from user or default]",
    "email": "[email or default]"
  }
}
```

Its top-level fields are `name`, `version`, `description` and `author`, and `author` holds a `name` and an `email`. Once the manifest exists, this plugin-dev command for Claude Code directs Claude to create a README.md template, add a .gitignore if one is needed (for example for `.claude/*.local.md`), and initialize a git repo if it is creating a new directory.